The `files` and `generated_files` arrays in a Compliance API Get chat messages response leave out some files when a Claude Enterprise chat continues in a session in the cloud. Anything Claude doesn't hand to the user, such as an intermediate file written by a script, stays in the session, and no endpoint can download it. Network connections that the session attempts are not listed by any endpoint either. The returned tool calls and their results are the only view of network activity.